For Microsoft Entra, a federation issuer's `issuer_url` is an exact copy of the `iss` claim in the tokens your workload presents to the Claude API through Workload Identity Federation. It is `https://login.microsoftonline.com/<TENANT_ID>/v2.0` for v2.0 tokens and `https://sts.windows.net/<TENANT_ID>/` for v1.0 tokens. Discovery mode suits both, because the two URLs share the same JWKS (the signing key set). This v2.0 issuer record is for Entra Workload Identity on Azure Kubernetes Service:

```json
{
  "name": "azure-prod-tenant",
  "issuer_url": "https://login.microsoftonline.com/<TENANT_ID>/v2.0",
  "jwks": { "type": "discovery" },
  "max_jwt_lifetime_seconds": 7500
}
```

A URL that differs from `iss` makes the exchange fail.